# Field map: where usage, stop reason and message ID appear in Claude Messages API replies

The location of a value depends on whether the Claude Messages API reply arrives as one JSON document or as a stream of Server-Sent Events (SSE).

**One JSON document.** A non-streaming reply includes `content`, an array of typed blocks; `usage`, an object with `input_tokens` and `output_tokens`; and `stop_reason` at the top level. With the cURL output saved in `$response`, bash reads them through `jq`:

```bash
stop_reason=$(echo "$response" | jq -r '.stop_reason')
input_tokens=$(echo "$response" | jq -r '.usage.input_tokens')
output_tokens=$(echo "$response" | jq -r '.usage.output_tokens')
```

Tool-use loops are the consumers of `stop_reason`.

**A stream.** Anthropic's example stream runs through six event types: `message_start`, `content_block_start`, `content_block_delta`, `content_block_stop`, `message_delta`, then `message_stop`. Every event has an `event: <name>` line and a `data:` line, and the JSON on the `data:` line repeats the name in its `type` field. Message-level values are split between the two ends of that sequence.

| Value | Event | Path in the event's data |
|---|---|---|
| Message ID (`msg_...`) | `message_start` | `message.id` |
| Stop reason, such as `"end_turn"` | `message_delta` | `delta.stop_reason` |
| Output token count | `message_delta` | `usage.output_tokens` |

The stop reason is therefore nested under `delta` in a stream, while the non-streaming reply has it at the top level. `message_delta` is the next-to-last event. The closing `message_stop` carries none of these values, since its data is just `{"type":"message_stop"}`.